Priya runs platform operations, and her team has just moved its alert receiver to a new hostname. She wants Anthropic's organization-level event notifications to go to the new address without retyping the label, notes and event list she configured earlier.

The Claude API's Update Organization Webhook Endpoint operation does this. She calls `POST /v1/organizations/webhooks/{webhook_endpoint_id}`, and because the update is partial, only the fields in her body change. Sending just `url` leaves everything else as it was. The feature is in beta and needs the `webhooks-2026-10-07` header.

```bash
curl https://api.anthropic.com/v1/organizations/webhooks/$WEBHOOK_ENDPOINT_ID \
    -H 'Content-Type: application/json' \
    -H 'anthropic-version: 2026-10-21' \
    -H 'anthropic-beta: webhooks-2026-10-07' \
    -H "Authorization: Bearer $ANTHROPIC_API_KEY" \
    -d '{"url": "https://alerts.example.com/anthropic"}'
```